Two simulated hit rates, computed from the same log of Claude API request times but with different cache durations, will differ by the requests that only the longer duration catches. That spread is the most an application could gain by keeping prompt cache entries alive longer. Each rate comes from a TTL walk (a hit is a gap to the previous request within the time to live), repeated for each TTL available on the platform. The result is the ceiling of the longer-TTL lever.